Aisha ported her code editor plugin from a remote Model Context Protocol (MCP) server to a local one reached over the stdio transport. With the remote Streamable HTTP setup, stopping a long test run meant closing that request's SSE response stream. Now she cannot find anything to close for a single request, and she has been restarting the whole server to stop one job.

MCP version 2026-07-28 explains the gap: stdio has no per-request stream to close. A client that wants to cancel a request on stdio MUST send a `notifications/cancelled` notification referencing the request ID:

```json
{
  "jsonrpc": "2.0",
  "method": "notifications/cancelled",
  "params": {
    "requestId": "123",
    "reason": "User requested cancellation"
  }
}
```

Aisha keeps track of each outstanding request's ID and puts it in `requestId`. The `reason` string is optional.